**What's `tuf-repo-cdn.sigstore.dev` doing in our MCP tunnel checklist? It isn't an Anthropic domain.**

It belongs to the verification step. Before you install or upgrade the Claude Enterprise MCP tunnel stack, cosign performs verification, and it needs outbound 443 TCP to both `us-docker.pkg.dev` and `tuf-repo-cdn.sigstore.dev`.

A second kind of traffic follows during the install or upgrade itself: Helm, cluster nodes, and Docker connect on 443 TCP to `us-docker.pkg.dev` or to your own registry mirror. Note the difference between the two. The mirror is an alternative for Helm, nodes, and Docker, while cosign's destinations are the two public hostnames.